**What labels can come back on a usage row? I'd like the complete list of dimension fields.**

In the Claude API's beta Get Token Usage By Dimension endpoint (`GET /v1/organizations/analytics/usage`), each row's `group` object carries these dimension fields: `actor`, `actor_type`, `agent_id`, `api_key_id`, `claude_project_id`, `claude_tag_category`, `claude_tag_user_id`, `context_window`, `deployment_id`, `environment_id`, `inference_geo`, `model`, `organization_id`, `product`, `rbac_group_id`, `service_tier`, `session_id`, `slack_channel_id`, `speed`, `tags`, `user_profile_id` and `workspace_id`.

Plan for nulls. Fields such as `service_tier`, `session_id`, `speed` and `workspace_id` are populated only when you name them in `group_by[]`. Even a grouped field can be null: `session_id` is null for usage outside a Claude Managed Agents session. Rows grouped by `rbac_group_id` overlap when users belong to several groups, so their sum can exceed the organization total.